Solveig relaunches a migration script without touching a character of it, and agents that had already finished begin working again. In her script, each file gets two agents: one converts it and another verifies the conversion.

She is using a Claude Code dynamic workflow, a JavaScript script that orchestrates subagents, where completed agents usually return saved results on relaunch. Her installed version is the first thing to check. Before Claude Code v2.1.305, completed agents could run again on a relaunch of an unedited script when its `pipeline()` items or `parallel()` tasks each ran more than one agent. `pipeline()` works through the items of a list, and `parallel()` runs a set of agent tasks at the same time. Her two agents per file match that pattern.

The fix is to update Claude Code, which stops those reruns for new runs.